Marisol runs a two-person agency that built a meeting scheduler for a dental clinic on top of Zoom. One morning it stops working, and she has no time to read through all of Zoom's developer documentation to find out which part broke.

The Zoom plugin for Claude has a slash workflow for this case, `/debug-zoom`. The plugin is partner-built and lives in the GitHub repository anthropics/knowledge-work-plugins, where the skill file is `partner-built/zoom-plugin/skills/debug-zoom/SKILL.md`. A slash workflow here is an explicit command implemented as a skill under the plugin's `skills/` directory.

The skill debugs a broken Zoom integration by isolating the failure point and then routing the user into the right Zoom references. Its stated aim is to debug these issues "without wandering through the entire docs set," so Marisol reads only the material tied to her failure.